**Earlier keys in `log_keys` after a planned rotation**

`log_keys`, the key array from `GET /v1/compliance/transparency_log/keys`, does not drop a key when a planned rotation replaces it. In the Access Transparency transparency log (beta, Compliance API), a rotation moves the signing of new checkpoints to a new key, while earlier keys remain in the array. Because the key that signed an older checkpoint can still be looked up there, a checkpoint your verifier saved before the rotation continues to pass its signature check afterward.